When every single Plugins API request comes back `404` and the Compliance API is off, one explanation is that the key has no organization of its own. Other keys relying solely on `read:compliance_org_data` for reads see `400` under that condition, but this kind of key sees `404` instead. Such a key has one more obligation when reading Claude Enterprise plugin data: it can never omit the `organization_id` query parameter, which identifies the target organization.